An owner at a parking-meter app company keeps flipping the switch for browser-based coding sessions, yet developers still can't start one. Automated feedback on pull requests has also gone quiet. The company encrypts its Claude Enterprise data with its own key.

Both symptoms are expected under customer-managed encryption keys (CMEK). In a Claude Enterprise CMEK organization, Claude Code on the web is off, and members can't start new sessions even if an owner turns the product on. Code Review is off as well and doesn't run on pull requests.

One route does respond to an owner's setting. Claude Code Desktop is off by default, but an owner can turn it on for local sessions: open **Organization settings** in claude.ai and go to the Claude Code page at https://claude.ai/admin-settings/claude-code.